**Which error types can I catch with the Claude TypeScript SDK? I'm new to it and don't know what they're called.**

The classes hang off the `Anthropic` default export of `@anthropic-ai/sdk`, so `import Anthropic from "@anthropic-ai/sdk"` gives you access to them. Among them are these four:

- `Anthropic.BadRequestError` signals a bad request.
- `Anthropic.AuthenticationError` covers authentication failures such as an invalid API key.
- `Anthropic.RateLimitError` means you were rate limited and should retry later.
- `Anthropic.APIError` is the general class for Claude API errors.

Use them with `instanceof` inside a `catch` block, for example `error instanceof Anthropic.AuthenticationError`. Since the first three all extend `Anthropic.APIError`, that general class also catches API errors that you have not handled individually.